**Q: My team argues most about liability caps, indemnities and who owns the IP. What does Anthropic's review-contract skill check on those three?**

Each of the three has its own key review points in the review-contract skill of the Legal Productivity Plugin (anthropics/knowledge-work-plugins).

- **Limitation of liability:** the cap amount, carveouts (liabilities left uncapped), whether the limit is mutual or unilateral, and consequential damages.
- **Indemnification:** scope, whether it is mutual or unilateral, the cap, IP infringement and data breach.
- **IP ownership:** pre-existing IP, developed IP, work-for-hire, license grants and assignment.

The skill has Claude assess each clause against your playbook, or against generic standards if there is none. It does not provide legal advice, so qualified legal professionals should review the analysis before you rely on it.